# Decision guide: fast mode, batch mode or `rtms` for Zoom transcription

The Scribe skill of the partner-built Zoom plugin (anthropics/knowledge-work-plugins) gives criteria for choosing how to transcribe audio. Zoom Scribe has a fast mode, which calls `POST /transcribe` and returns synchronous JSON immediately, and a batch mode, which calls `POST /jobs` and delivers results asynchronously through status checks or a webhook.

**Is a user uploading one file?** Pick fast mode, which is best for one short file and interactive UX. The skill also recommends it when latency matters more than throughput and when file size and duration are manageable.

**Are there many files to process?** Pick batch mode, which suits archives and long media as well. It is also the recommendation when transcripts can arrive later, or when a storage-centric workflow fits better than direct upload.

**Is the audio coming from a browser microphone?** Fast mode is the skill's choice for pseudo-streaming, meaning short microphone chunks sent from a browser UI as repeated file uploads. Chunking lowers the chance of a frontend `504` on longer synchronous requests, and it yields incremental transcript updates without waiting for one long request. The skill limits this design, though: it is not the preferred production design for live audio capture, and it should be used only when a lightweight browser demo or a rough incremental transcript is acceptable.

**Does the product need real live transcription?** Avoid pseudo-streaming when the requirement is stable low-latency live transcription, lower overhead, or stronger continuity across utterances. For true live media streams, low-latency server ingest, or continuous in-meeting audio, the skill says to use `rtms`.